A logistics company runs a dispatch assistant on the Claude API. Its infrastructure lead already manages cloud accounts for the rest of the business and asks whether the safety data tied to the assistant's workspace can live in storage that the company itself owns.

Customer-owned storage does this. It is a feature of Enterprise Frontier Safeguards (EFS), which is in beta. With it, a workspace's Sealed Safety Data is kept in a bucket in the customer's own cloud account, such as an Amazon S3 bucket.

The lead's team creates the bucket in its own account, connects it in the Claude Console, and confirms that the Sealed Safety Data arrives in it. An organization on Claude Platform on AWS starts with the EFS setup for that platform, and one on Claude Models on Google Cloud (Anthropic managed) starts with the EFS setup for that offering.